A ticket in a meal-delivery startup's backlog reads "move the menu-description writer off Claude Sonnet 5, launch discount ending." The engineer who picks it up wants to know whether the migration is still needed for cost reasons.

The reason behind the ticket no longer holds. At launch, Claude Sonnet 5's price of $2 per million input tokens and $10 per million output tokens was announced as introductory pricing through August 31, 2026, with an increase to $3/$15 scheduled for September 1, 2026. That increase will not occur, and $2/$10 is now the standard price.

For a month of 20 million input and 5 million output tokens, the writer costs $40 plus $50, or $90. At the canceled rates it would have been $60 plus $75, or $135. The engineer can budget with the $2/$10 figures.